**Idle compaction in VS Code and Claude Desktop's Code tab**

Idle compaction is a Claude Code feature that summarizes a large conversation while it sits unused. Claude Code 2.1.314 brought it to VS Code and to the Code tab of Claude Desktop. It applies to a conversation of 200K+ tokens that has been left idle. The summary is used on the user's next message on one condition: the prompt cache has expired.